**Which systems does Claude for Manufacturing connect to?**

Four: Autodesk Fusion, Infor, Microsoft 365 and Oracle NetSuite. These are the connectors included in the Claude for Manufacturing plugin, alongside its 17 skills. Through them, Claude works from the systems a manufacturer already runs when it drafts quotes, quality reports and supplier requests. Software outside that list of four is handled differently. Anthropic's guidance is to save regular exports from such a system to Microsoft 365, and Claude then works from the exported files.